A test request that confirms your setup works is the last step in leaving Claude Models on Google Cloud (Google managed), and your own code runs after it. Several things come earlier. The account is set up, every calling identity receives the IAM role `roles/claude.user`, and environment variables hold the project and workspace ID. Next the SDK package with the new client is installed, the import and client are swapped, and model IDs and features are reviewed. Together these steps make up the migration to Claude Models on Google Cloud (Anthropic managed).